**Started a Claude Code task in the cloud, now want it in my terminal. How? And can I go the other way?**

Run the `/teleport` command:

```
/teleport
```

It pulls a cloud Claude Code session down into your local terminal so you can continue it there. For the opposite direction, use `--cloud`, which takes a local task and sends it to run in the cloud. The pair is easy to keep straight by destination: `/teleport` ends at your terminal, and `--cloud` ends in the cloud.